**The code exchange gave me an `access_token` for a customer who approved `org:billing_attribution` only. So I store it as their token and call the Claude API with it, right?**

No. With Linked billing, the Claude Platform beta in which customers pay for your product's Claude usage through their own Claude organization, the code exchange does return an `access_token` after an approval of only the deprecated scope `org:billing_attribution`. That value is not the customer's own access token, and you shouldn't use it as one.

The field being present doesn't change the rule for this scope: the customer has no token of their own, and you bill them only as your app's operator service account. For real customer tokens, turn on `billing:attribution` and **Offline access**, confirm the app has a default workspace, and have the customer approve again.